A real-estate listing assistant relies on a vendor's hosted actions, and the vendor has just retired one called `bulk_relist`. The developer's settings still mention it, and she is about to ship an emergency fix for fear that requests will be rejected.

The stale name does not cause a rejection. In the MCP connector, a beta feature that links the Messages API to remote Model Context Protocol (MCP) servers, a toolset's `configs` object maps tool names to per-tool settings. The API accepts a name there even when the server has no such tool, because a server's tools can change. This toolset remains valid:

```json
{
  "type": "mcp_toolset",
  "mcp_server_name": "listings-mcp",
  "configs": {"bulk_relist": {"enabled": false}}
}
```

A misspelled tool name passes validation for the same reason. The server name is treated differently: `mcp_server_name` must match a server defined in `mcp_servers`.